The **Traces endpoint URL** overrides the address that the Claude API would otherwise build for an OpenTelemetry destination, which is the OTLP endpoint URL plus `/v1/traces`. It takes a full URL, for example `https://gateway.example.com/custom/traces`, and its host must match the host of the OTLP endpoint URL. The field is optional and sits under **Advanced** in the destination's **Traces** section in the Claude Console.